**Q: New to this. What's the rough order of work to get Claude Desktop pulling its settings from our own server?**

You are describing a bootstrap server, an HTTPS endpoint that returns each user's configuration. The setup has five steps:

1. Decide how the app authenticates to your server, and follow the steps for that mode.
2. Host an HTTPS endpoint that authenticates and authorizes every caller.
3. Return the caller's configuration as JSON, including every key you want applied, since keys your server can set are not inherited from MDM.
4. Place the bootstrap keys that point at the server (such as `bootstrapUrl`) on each device, through an MDM profile or a user-imported JSON file.
5. Open Claude Desktop on a test device, and sign in if prompted.